Sending something other than a valid workspace ID in the header that selects a workspace, `anthropic-workspace-id`, makes the Claude API reject the request. The cause lies in the header's value, which differs from leaving the header out with an organization-scoped key. Both cases return a 400 `invalid_request_error`, and the bad-value case can be told apart by its message: `anthropic-workspace-id header must be a valid workspace ID.`